Pydantic's `json_schema_extra`, Zod's `.meta()`, and ArkType's `.configure()` can each put nonstandard keywords into a schema for Claude structured outputs. The result may be a property with a custom keyword:

```json
{ "type": "string", "x-order": 1 }
```

The Python and TypeScript SDK helpers for JSON outputs move keywords like this into `description`. Strict tools and raw schemas keep them, and most such keywords return a 400 error, so remove them there. Some rules and limits differ on Claude 5.5 and earlier models.